**Closing an Anthropic Java SDK client: two consequences for async code**

Closing the client affects more than the client object. First, a custom executor passed through `completionExecutor` (available in the latest Java SDK version) is shut down if it is an `ExecutorService`. Such an executor should therefore serve this client alone, not other clients or other parts of the application. Second, async Claude API calls still in progress are at risk and can fail with `RejectedExecutionException`, so wait for them to finish before closing.